Claude for Legal's README says plainly: "These plugins do not represent Anthropic's legal positions." It describes them as tools that help lawyers analyze issues. When one of the plugins' skills includes a checklist item, a suggested framework, a risk flag, or a characterization of case law or regulatory guidance, that content is an aid to the reviewing attorney's own analysis and not a statement of how Anthropic views the law.